Zero data retention (ZDR) eligibility extends to prompt caching on Claude's `/v1/messages` endpoint, with restrictions applying to Covered Models. Your prompts and Claude's outputs are not stored. What the feature does keep is held in memory: KV (key-value) cache representations and cryptographic hashes of the cached content. These remain for the cache TTL, meaning the lifetime of the cache entry, and are promptly deleted after it expires. The minimum TTL is 5 minutes for the standard cache and 1 hour for the extended cache.